**Attaching every skill in a folder to an agent**

Listing skills one at a time isn't necessary when a Claude API agent should get everything under `skills/`. With `ant apply` (`ant` CLI 1.30.0 or later), one entry in the agent file's `skills` list covers them all: the glob `../skills/*`. A README or another non-skill item caught by the pattern is passed over. An empty result is treated differently, because any path or glob with no match at all is an error.